**Q: A Cowork scheduled task on my Windows PC ran without one of its attachments. The file is EFS-encrypted and sits on my D: drive. I assumed the task would fail outright if a file was missing. What happened?**

That matches a change in Claude Desktop v6.28899.6 (2026-11-20). On Windows, Cowork stopped attaching a file encrypted with EFS when the file was on a local drive other than the app's data drive, or in some sync folders. If D: isn't the drive that holds the app's data, your file falls under this rule.

The missing attachment doesn't cancel anything. With that release, the app said that it couldn't attach the file, the message or scheduled task went ahead without it, and Claude was told.